**MDM says delivered, but the Mac's Claude Desktop window is editable**

An MDM can report a profile as delivered to a Mac while **Developer → Configure Third-Party Inference…** in Claude Desktop still allows edits. Unless the profile was meant to hold only app-behavior keys, this means that the app received no key it recognizes. Don't expect an error message: on macOS, Claude Desktop on third-party (3P) looks up each managed key by its name and skips unknown spellings without comment. Check the profile for misspelled keys.